Setup is nearly finished for a tiling subcontractor whose clients pay late. Her question is simple: what should she do next, now that her books and email are connected?

Anthropic's Small Business plugin builds an answer into onboarding. The pass criteria for the smb-onboard skill end with "Offered a next skill naturally at the end", so Claude closes the session by suggesting something to try. A skill here is one of the plugin's workflows. In the example transcript, the made-up owner has listed slow-paying contractors among her top headaches, and Claude finishes by offering the invoice reminder skill: "Want to try the invoice reminder skill right now? Say "invoice chase.""

Saying "invoice chase" starts it. The plugin's README adds that every skill pauses before taking action, and that nothing sends, posts or gets paid without the owner's say-so.